Outside patent counsel for a toy company opens a first-look memo on a motorized puzzle and thinks two of the flagged patents are a stretch. She asks why they were included.

The memo came from the fto-triage skill in Anthropic's ip-legal plugin (claude-for-legal repository), which does freedom-to-operate triage, and the skill tells Claude always to err toward over-flagging. Its reasoning compares the two possible mistakes. Under-flagging a blocking patent is a "one-way door": "a product launched, a deposition a year later, treble damages on the table." Over-flagging is a "two-way door," because the attorney narrows the list in a read-through. The instruction is "Stay on the two-way door side. Always."

Striking the two weak patents during her read-through is the correction the skill expects an attorney to make.